A data analyst wrote a Claude Code slash command that converts files between formats, and a paragraph describing the conversion leaves coworkers unsure what they will get back. She would rather show them.

The "example-driven documentation" pattern, from the documentation-patterns reference of the plugin-dev plugin's command-development skill in Anthropic's claude-plugins-official repository, puts examples first. A brief "What This Does" statement opens the file. Examples then show the Input, the Command and the resulting Output. In the first, `data.json` holds `{"name": "test", "value": 42}`, the command is `/transform data.json yaml`, and `data.yaml` contains:

```yaml
name: test
value: 42
```

A second example converts CSV to JSON. A third adds option flags, `/transform data.json yaml --pretty --sort-keys`, with the result "Formatted YAML with sorted keys". Only after these does the command process the user's own first and second arguments, `$1` and `$2`:

```markdown
## Your Transformation

File: $1
Format: $2

[Perform transformation...]
```